Kwame manages a fleet of laptops that have never received any centrally deployed Claude Code configuration. His first policy will be a single line that blocks outside browsing in the desktop app, and several of the machines run Windows with developers working in WSL.

The key for the block is `disableBrowserExternalNavigation`, but on a computer that runs the desktop app and gets no other Claude Code managed settings, it shouldn't be deployed alone. The managed settings he creates should also set `parentSettingsBehavior` to `"merge"`:

```json
{
  "disableBrowserExternalNavigation": true,
  "parentSettingsBehavior": "merge"
}
```

The Windows machines need one more step in his plan. Creating a managed settings file on Windows causes users to lose WSL sessions until the administrator allows them. Kwame should therefore allow WSL sessions as part of the same rollout, or his WSL developers will be without them in the meantime.